**I'm new to this. Is there a way to stop Claude Code from touching certain files, and which ones would the setup plugin flag?**

Yes, with a hook, which is a command that Claude Code runs automatically in response to an event. The claude-automation-recommender skill, part of the claude-code-setup plugin, has two blocking rules in its quick reference. If Claude finds `.env` files, it should recommend a hook that blocks `.env` edits. If it finds lock files, such as `package-lock.json` or `Cargo.lock`, it should recommend a hook that blocks lock file edits.

The skill describes both as PreToolUse hooks. Its reasons are preventing accidental secret exposure and keeping lock files changing only through the package manager. The skill itself only recommends; it doesn't modify files.